Competing answers to one approval need a tie-breaker, and in the Python reference custom tool loop for Claude Managed Agents the earliest processed answer wins. The identity of the sender plays no part. If that answer is an allow, a prompt still waiting on a person is ended. These answers are `user.tool_confirmation` events. Because any sender counts, a script able to use a self-hosted worker's cloud credentials, an API key or a Claude API access token could supply the deciding event for its own call, and such credentials should never be available to it.